**Q: If I ask Claude something during a call with Claude Meetings, will it talk back out loud? And does my question stay between the two of us?**

By default it won't speak its reply. In Claude Meetings, Anthropic's beta feature that puts Claude on video calls, team members can put questions to Claude during the call either by speaking or by typing in chat, and Claude's default is to answer in writing. The answer is also not private when it lands in the meeting chat: anything Claude posts in the call's chat is visible to everyone on the call. If someone asks what last year's event cost and Claude posts the figure in chat, every participant can read it.